**What a working credential swap looks like from inside a sandbox**

A fake-looking variable and a successful authenticated call together show that the egress gateway of a self-hosted Claude Managed Agents server works. Take a `GITHUB_TOKEN` environment variable credential for `api.github.com`, and start a session with its vault. Have the agent run `curl -sS -H "Authorization: Bearer $GITHUB_TOKEN" https://api.github.com/user`; the GitHub profile of the token's account should come back, because the gateway substituted the real token. Yet `printenv GITHUB_TOKEN` should reveal only a placeholder, recognizable by the prefix `cma_ph_`.